Deleting a storage destination, which ends Anthropic's use of a customer-owned bucket in Enterprise Frontier Safeguards (EFS, in beta), is restricted by platform. On Claude Platform on AWS, the delete is unavailable once a workspace has used the destination. On Claude Platform, a destination for an Amazon S3 bucket can be deleted only when Anthropic's records show that the organization uses Claude for internal tools alone. Any organization that can't delete should speak with its Anthropic account team before it removes Anthropic's access.